**Briefing: three tool families in the Unwrap plugin**

*Subject.* Unwrap is a customer feedback search and analysis plugin that appears in the Claude marketplace. Its page is claude.com/marketplace/plugins/unwrap, and users can add it to Claude from there. The listing presents its tools as a single flat list of names. This briefing sorts thirteen of them into three families according to the words in those names.

*Feedback entries and data.* Four tools refer to feedback entries or feedback data:

- `sample_feedback_entries`
- `analyze_entry_text`
- `classify_feedback_entries`
- `query_feedback_data`

*Segments and filters.* Three tools mention segments or filters:

- `search_segments`
- `list_segment_field_values`
- `discover_filter_schema`

*Groups.* Six tools have "group" or "groups" in their names, which makes this the largest of the three families:

- `search_groups`
- `search_actionable_groups`
- `get_group_insights_playbook`
- `prepare_group_build`
- `confirm_group_build`
- `get_group_build_status`

*Patterns in the names.* Within the group family, two names begin with `search_`, and three share the phrase `group_build`, one with the prefix `prepare_`, one with `confirm_` and one with `get_` plus the suffix `_status`. The remaining group tool is `get_group_insights_playbook`. Among the entry and data tools, every name starts with a different verb: sample, analyze, classify and query. The segment and filter tools likewise use three separate verbs, namely search, list and discover.